A threat-briefing newsletter tool shows a footer under each draft: "Model knowledge current to ____." The developer, whose organization is verified for Claude Mythos 5.2, filled the blank with the model's release month, November 2026.

The right entry is June 2026. That month is both the training data cutoff of Claude Mythos 5.2 and its reliable knowledge cutoff, meaning the date through which the model's knowledge is most extensive and reliable. Claude Fable 5.2 and Claude Haiku 5.5 have the same June 2026 reliable knowledge cutoff. Claude Opus 5.6 and Claude Sonnet 5.6 reach further, to October 2026.

For a briefing on events from August 2026, the developer can include the relevant material in the prompt to Claude Mythos 5.2, or consider one of the two models with the October cutoff.